**Grouping access activities by organization: which field?**

*I'm building a report of Security posture reads per linked organization from `compliance_api_accessed` activities. We call the Compliance API with our parent organization's key. Group on `organization_uuid`?*

With that key, no. A Security posture request made with a key for the parent organization records an activity whose `organization_uuid` is `null`, so all those reads would land in one empty group. Use the activity's `url` field, which names the organization that was read. The endpoint path is `/v1/compliance/organizations/{organization_id}/security_posture`, and each call reads exactly one organization. Keep the recording conditions in mind for your totals: the activity is recorded for requests that pass the key, scope and version checks with no query parameter, and failed requests are included.